Adding one record to a stored dashboard takes several steps for a listener in the email-agent demo of anthropics/claude-agent-sdk-demos, because its UI State and Components Specification saves UI state as a whole object. The listener first fetches the current data. The state may not exist yet, so a null result is replaced with empty `expenses` and `income` arrays and empty `categories` and `monthlyTotals` objects. After editing, the complete object is written back. In TypeScript, the fetch is `context.uiState.get<FinancialDashboardState>('financial_dashboard')` and the write is `context.uiState.set(stateId, state)`.

```typescript
if (!state) {
  state = { expenses: [], income: [], categories: {}, monthlyTotals: {} };
}
```